Asking about past meetings in a chat is handled by a native panel that streams tokens as it answers. Two limits apply: the panel recalls policy-authorized meetings, and the search behind it is policy-bound and read-only. This chat panel is part of Minutes Conversation Memory, a plugin listed in the Claude marketplace that keeps meeting recordings and transcripts on the user's machine.